**Decision guide: can this Zoom Video SDK for Web session show a gallery in HD?**

This guide draws on the Video SDK Web reference in the partner-built Zoom plugin for Claude (anthropics/knowledge-work-plugins). A gallery view shows several participants' videos at once. The reference's HD detection flow has four steps, shown together in one function:

```javascript
async function checkHDCapability(client) {
  const sabAvailable = typeof SharedArrayBuffer === 'function';
  const compatibility = ZoomVideo.checkSystemRequirements();
  const features = ZoomVideo.checkFeatureRequirements();
  const stream = client.getMediaStream(); // after joining

  return {
    sharedArrayBuffer: sabAvailable,
    videoCompatible: compatibility.video,
    hdSupported: stream.isSupportHDVideo(),
    maxQuality: stream.getVideoMaxQuality(),
    maxRenderable: stream.getMaxRenderableVideos(),
    multipleVideos: stream.isSupportMultipleVideos(),
    virtualBackground: stream.isSupportVirtualBackground()
  };
}
```

**Does the environment qualify?** Read `sharedArrayBuffer` and `videoCompatible`. The first comes from testing for SharedArrayBuffer, which HD requires, and the second comes from the `.video` property of the system requirements check. A third step checks feature requirements.

**Is a gallery possible?** `isSupportMultipleVideos()` answers that question. The reference advises degrading gracefully when it returns false, as on mobile Safari and lower-end devices.

**How many videos can appear?** `getMaxRenderableVideos()` returns the maximum number of videos that can be rendered.

**How many of them can be HD?** The reference sets a ceiling of 2 concurrent 720p subscriptions and 1 concurrent 1080p render, so check `hdSupported` and `maxQuality` and then plan within those limits.

**When should the gallery change?** The SDK is event-driven, a point the reference marks as critical. The application must listen for events and render or detach videos accordingly.